Suppose an Azure Functions app swaps its Microsoft Entra token for a Claude API access token through Workload Identity Federation and gets back a `401`. The error type is `authentication_error`, the message says `Authentication failed`, and the response is opaque about the cause. The deny reason is found in the Claude Console, on the authentication history page (`platform.claude.com/keys/workload-identity?tab=history`). Read it there first. Then decode the Entra token and look at its issuer, lifetime, audience and claim names, where Azure-side failures most often come from.